**Is `async_tools` a true/false flag?**

*Writing a config schema for Claude Managed Agents sessions. I typed `async_tools` as a nullable boolean. Correct?*

No. The field takes an object with a `type` key. Async tools, which let the agent keep working while its tool calls run, are on when the session is created with `{"type": "enabled"}`. In the Python SDK:

```python
session = client.beta.sessions.create(
    agent=AGENT_ID,
    environment_id=ENVIRONMENT_ID,
    async_tools={"type": "enabled"},
)
```

The other value is `{"type": "disabled"}`, which is also what a session gets when the request leaves the field out. Remove the nullable part of your schema too, because the API rejects `null` with a 400 error. To express "not set," omit the key from the request entirely.